**Nowhere to put a per-model fallback speed?**

Imagine a fast mode request on the Claude API whose refusals should always be retried at standard speed. That choice lives on a fallback entry, and only models you name yourself have entries that accept it, for example `{"model": "claude-opus-4-8", "speed": "standard"}`. If the request lets server-side fallback use `fallbacks: "default"`, no entry is able to set `speed`, so replace `"default"` with your own named models.